**`Skills.New` and `Skills.Get` (Anthropic Go SDK, beta)**

`client.Beta.Skills.New` creates a skill by sending POST /v1/skills with an `anthropic.BetaSkillNewParams` value. `client.Beta.Skills.Get` retrieves an existing skill by sending GET /v1/skills/{skill_id}, and so takes a `skillID` string before its `anthropic.BetaSkillGetParams`. These two beta methods of the Anthropic Go SDK share a return type, `*anthropic.BetaSkill`.

```go
client.Beta.Skills.New(ctx context.Context, params anthropic.BetaSkillNewParams) (*anthropic.BetaSkill, error)
client.Beta.Skills.Get(ctx context.Context, skillID string, query anthropic.BetaSkillGetParams) (*anthropic.BetaSkill, error)
```